**Decision guide: which tools to connect to Enterprise Search**

Anthropic's Enterprise Search plugin searches whichever tools a user connects via MCP, which it calls sources. Seven kinds are supported and any combination is allowed, so the choice can follow the questions a team asks.

**Begin with three.** The plugin's README recommends connecting chat, email and cloud storage first.

- Chat brings in messages, threads, channels and DMs.
- Email adds emails, attachments and conversations.
- Cloud storage covers docs, sheets, slides and PDFs.

**Add others as needed.** The README's advice continues with a wiki, a project management tool and a CRM.

- If answers depend on internal documentation or runbooks, connect a wiki or knowledge base.
- For questions about tasks, issues, epics or milestones, connect a project management tool.
- When accounts, contacts or opportunities matter, connect a CRM.

**Consider ticketing.** The seventh kind is ticketing, which finds support tickets and customer issues. It is searchable like the others, although the README's suggested order does not mention it.

**Help from the plugin.** Enterprise Search runs on three skills: Search Strategy, Source Management and Knowledge Synthesis. Source Management is the one concerned with connections. It knows which MCP sources are available and guides the user to connect new ones. The same skill manages priority among sources and handles rate limits. Search Strategy and Knowledge Synthesis cover the rest of the work, with the first preparing the searches for each tool and the second combining the results into an answer.